An open-source maintainer wants an agent to fix small bugs in her charting library. So far she copies source files into the conversation, copies the fixes back out and opens each pull request herself.

GitHub access in Claude Managed Agents replaces that shuttling, and it has two parts. The first is repositories mounted in the sandbox, the environment where a session's tools and code run. The second is the GitHub MCP server, which the session uses for pull requests.

The two parts line up with the two halves of her routine. With the library mounted, the agent has the code in its sandbox and nothing needs pasting. With the GitHub MCP server, pull request work can happen from the session too, so the fix and its pull request come out of the same place.